Claude in Chrome, Anthropic's extension that lets Claude operate web pages for you, needs a small setup before it can prepare you for tomorrow's meetings. Open Google Calendar so that it shows tomorrow's date, and open Gmail in another tab. Make sure you are logged into both. Claude then navigates between the two tabs to gather context for each meeting.